**Q: I assume Anthropic's "Claude Code for Service Delivery" webinar is all talk, with nothing shown actually running?**

That assumption is mistaken. The on-demand webinar, led by Head of Claude Code Boris Cherny for professional services delivery teams, features live demonstrations of Claude Code powering real modernization workflows. The example Anthropic names is COBOL-to-cloud migration, meaning the move of systems written in COBOL to the cloud. Anthropic describes these as migrations "that compress months into weeks." That time saving is Anthropic's own claim in its description of the webinar. Besides the demonstrations, the session has dedicated time for Q&A with Cherny.